A head of analytics at a logistics company has been asked to put a question-answering bot in the company chat so warehouse managers can pull numbers themselves. She wants an account from a team that has already run one.

Anthropic published such an account on August 13, 2026: "Self-service data analytics in Slack: how Anthropic deploys Claude Tag for ad-hoc questions," written by Clement Peng and Lily Zhao. In it, Anthropic's data team set out its five most important learnings from the preceding year of deploying a data analytics agent in Slack, built on Claude Tag. The article addressed four concerns: distribution, permissions, freshness and observability. It deliberately did not repeat the team's earlier advice on accuracy, which the authors said still applied.